**Glossary: shortcuts that inflate an eval score**

An eval of a Claude API application is a set of cases, each with a prompt and an expected answer, scored by a grader. These terms name the ways a case can be passed without the work it was written to test, along with the controls that expose them.

**Annotation artifact.** A surface pattern that predicts the right answer without solving the task. Question length, keywords and option order are typical examples.

**Trivial baseline.** A predictor that does no real work, such as a no-op or one that always returns the majority class. Scoring one against the eval tests for annotation artifacts: if it lands well above chance, part of every score reflects the artifact rather than the task.

**Label leakage.** The expected answer, or a near-paraphrase of it, appears somewhere the model can see. The places to search are the prompt, the few-shot examples, the system message, a tool description and any file the agent can read.

**Golden set.** The collection of cases with their reference answers. Copy-pasting few-shot examples out of it is a common cause of label leakage.

**Answerable from memory.** A case about a real, named entity that the model may get right from parametric memory (knowledge held in its weights), although the intent was to test retrieval or tool use.

**Obscure or synthetic subject.** The remedy for the previous entry. When the eval must show that the model can do the retrieval or tool-use work, its subjects have to be little known or invented, so that recall alone does not carry the case.

Annotation artifacts, label leakage and answerability from memory are three distinct shortcuts, and an audit looks for each one separately.